**Q: If I'm overseeing an agent-driven language migration and errors are pouring in, where should my own attention go?**

On the patterns. Anthropic's best practices for code migrations with Claude Code, published in July 2026, tell engineers not to focus on individual failures. Those are the job of the loop, the repeating cycle in which agents implement, review and fix, and fixer agents burn them down. Jarred Sumner's Zig-to-Rust port of Bun shows what a pattern looks like. He hit thousands of Rust module errors after fixing cyclic imports that Zig's lazy compilation tolerated, and he fixed the loop by encoding logic to classify which dependence to delete, move, or restructure the boundary.